The justification for a breadth pass, the eval hill-climbing round that applies minimal coverage for many uncovered dimensions at once, rests on three points. The dimensions are independent of one another. The question being asked of the Claude-powered app is coverage, not attribution of an effect to one change. And no single addition would move the eval score enough to be measured by itself. These reasons are why the round may set aside the usual limit of one change per round.